**Q: Checking my understanding: in tabular-review, even a date or currency cell needs an exact quote behind it, not only the `verbatim` columns?**

Yes. The tabular-review skill in the corporate-legal plugin of Anthropic's claude-for-legal repository applies its verbatim-quote rule in two places. It covers `verbatim`-typed columns, whose value is itself an exact quote. It also covers the companion quotes attached to `classify`, `date`, `duration`, `currency`, `number` and `free` cells, which are the passages that support the typed answer. The skill says the supporting quote carries the same verbatim obligation as the cell value. An effective date in a `date` column therefore needs a character-for-character copy of contiguous contract text, retrievable at the cited `location`, before the cell can be marked `answered`.